When one dashboard page holds many charts, turning their animations off is a recommended performance step. The recommendation comes from the build-dashboard skill, which produces self-contained interactive HTML dashboards as part of the data plugin in Anthropic's knowledge-work-plugins repository. For charts drawn with the Chart.js library, the way to do it is a single setting placed in the chart's options:

```javascript
animation: false
```